Before asking Claude to explain last month's movements for his division, a junior accountant wonders what he needs to gather. He has several exports on his desktop and isn't sure which ones matter.

The variance-commentary skill, in the month-end-closer plugin of Anthropic's anthropics/financial-services repository, works from three inputs: current-period actuals, prior-period actuals, and budget. All three must cover the same scope. If his actuals describe one division, the prior-period figures and the budget should describe that same division. From these inputs the skill produces a commentary table.

The three sets match the two comparisons the skill makes, current against prior period and current against budget, so each one has a role. He pulls this month's actuals, last month's actuals and the division's budget, then checks that their scope agrees.